**Q: Clarity trend jumped. That means the UX changed, yes?**

Not necessarily. A shift in Microsoft Clarity's aggregate behavior trends can plausibly come from a discontinuity in consent, masking, tracking or retention, with no change in the user experience behind it. The Clarity Insights Skills - Automations.app plugin on the Claude marketplace includes a skill for this check, `clarity-consent-coverage-discontinuity`. Per the listing, it identifies whether the change in the aggregate trend plausibly reflects one of those four kinds of discontinuity or a UX change. Its judgment is one of plausibility. The skill also prescribes privacy-preserving measurement.